# Runbook review: preparing cloud resources for Enterprise Frontier Safeguards

A teammate drafted this runbook for Enterprise Frontier Safeguards (EFS, in beta) on Claude Models on Google Cloud (Anthropic managed):

1. Decide whether we want our own bucket.
2. If so, share the bucket that our other organization uses.
3. Register the bucket's key with Anthropic as our encryption key.
4. Rely on Cloud Audit Logs to see who changes these settings.
5. Expect identical Claude Console prompts in every organization.

**Line 1.** The bucket is required. The optional item is your own encryption key; a workspace without one uses an Anthropic-managed key. Add where the work happens: the Data retention page (platform.claude.com/data-controls/retention), set to **Organization** at the top.

**Line 2.** Don't share. Customer-owned storage on Google Cloud Storage calls for a new bucket for this organization alone, unless this same organization already has a bucket to use. Add creating and testing the bucket as a step ahead of turning on EFS.

**Line 3.** These must be two keys. One is created with the bucket and belongs to it. For the other, create a separate customer-managed key in Google Cloud KMS and register it with Anthropic under **Encryption keys**.

**Line 4.** Cloud Audit Logs misses some Data retention page changes: those to storage destinations, to the policy for new workspaces, and to a workspace's storage, key, or Anthropic Human Review.

**Line 5.** One case differs. If an organization with EFS access has both a Legacy Zero Data Retention (ZDR) arrangement and a Business Associate Agreement (BAA) with Anthropic, the Claude Console presents a required checkbox about protected health information each time EFS is turned on for a workspace.